# Operator questions: running a worker that wraps an MCP server

These answers concern Claude Managed Agents, in beta on the Claude API and Claude Platform on AWS under the header `managed-agents-2026-04-01`. The setup is a self-hosted sandbox whose worker, the `EnvironmentWorker` from the Python, TypeScript, or Go SDK, forwards custom tool calls to a Model Context Protocol (MCP) server on your network and posts each response back.

**The server team shipped a new tool. What do I do?**
Redeclare the server's tools first. You can do so on the agent, or on a session that is idle by updating its agent configuration. After that, restart the worker. Both steps are required.

**What does the agent receive when an MCP tool fails?**
If the server reports a tool error, the worker passes it on as an error tool result, and the model can respond to it.

**How do I keep a hung call from stalling?**
Configure a timeout on the MCP client. The hung call then ends as an error result, which is quicker and easier to understand. With the Python MCP SDK, where `read` and `write` are the streams from `streamable_http_client`:

```python
from datetime import timedelta
from mcp import ClientSession

ClientSession(read, write, read_timeout_seconds=timedelta(seconds=60))
```

**Someone wants to add a server that we neither run nor trust. Is that acceptable?**
No. Wrap only servers that you operate or trust. Whatever a wrapped tool supplies, whether its name, its description, or its results, goes into the model's context as untrusted input. That text can steer the agent's use of other tools, including `bash`, which runs on the worker host.

**Should a trusted server be declared in full?**
Declare just the tools that you mean the agent to use.